A customer has asked Marisol, an account manager, how long her company keeps data. Two teammates in Slack remember two different answers, and she wants the written policy before she replies.

Claude Tag, Claude addressed as `@Claude` in Slack, looks up policies in connected docs, so she doesn't have to depend on recollection. She asks in the channel where the question came up:

```text
@Claude what's our policy on data retention, and which doc says so?
```

The second half of the prompt matters. Asking for the doc keeps the answer checkable, since Marisol can open what Claude read. The reply lands in the same thread. For the search to reach the policy, the channel needs a "Knowledge and docs" connection, such as Google Drive, Notion or Confluence, to the tool that holds it.